Rather than touch the website's files, a systems administrator at a sports news outlet, Hannah, added firewall rules that drop traffic from the addresses Anthropic's crawlers use. She considers the site opted out.

Her workaround isn't dependable. Opting out of crawling by Anthropic's bots (ClaudeBot, Claude-User and Claude-SearchBot) requires modifying robots.txt. Alternate methods such as blocking the IP addresses the bots operate from may not work correctly or persistently guarantee an opt-out, because they impede Anthropic's ability to read the site's robots.txt file, which is where the opt-out is expressed. Hannah should lift the IP block so that the file can be read, then add the directive in the top-level directory of the site and of every subdomain to be covered. For ClaudeBot it reads:

```
User-agent: ClaudeBot
Disallow: /
```